The client-letter skill of the legal-clinic plugin, in Anthropic's claude-for-legal repository, lists three things to confirm before any of its letters is sent. First, the draft has been reviewed per the supervision protocol in `~/.claude/plugins/config/claude-for-legal/legal-clinic/CLAUDE.md` (queue / flag / lighter-touch). Second, all internal review labels have been removed from the client-facing copy, meaning `[AI-ASSISTED DRAFT]` and any `[VERIFY]` or `[FACT NEEDED]` tags. Third, the sign-off conforms to the jurisdiction's student practice rule for law-student-signed correspondence.